Linked billing (beta, Claude API) supports models from five families.

- Opus: `claude-opus-5-6`, `claude-opus-5-5`, `claude-opus-5`, `claude-opus-4-8`, `claude-opus-4-7`, `claude-opus-4-6`, `claude-opus-4-5-20251101`
- Sonnet: `claude-sonnet-5-6`, `claude-sonnet-5-5`, `claude-sonnet-5`, `claude-sonnet-4-6`
- Haiku: `claude-haiku-5-5`, `claude-haiku-4-5-20251001`
- Fable: `claude-fable-5-2`, `claude-fable-5-1`, `claude-fable-5`
- Mythos: `claude-mythos-5-2`, `claude-mythos-5-1`, `claude-mythos-5`, `claude-mythos-preview`

The feature lets a product's customers pay for Claude usage through their own Claude organization.